**Reading a flagged message through the Compliance API gives `Not found`, though my Compliance Access Key works on other calls. Do I need a new key?**

A key is the wrong credential for that call. A flagged message read takes an access token for flagged messages in place of a key, so obtain that token and send it.

Other situations also break the usual "check your key" advice for a bare `Not found`. On Claude Platform on AWS and on Claude Models on Google Cloud (Anthropic managed), you authenticate with the platform's credentials, not a key. On the transparency log endpoints, a valid key can receive this body when no log exists that the key can read.